Continuing a refused Claude API response on a fallback model, under the fallback credit beta, requires ordered cleanup of the partial output. Client `tool_use` blocks lacking a `tool_result` go first. Next goes any `fallback` block left by an earlier server-side fallback, unless the retry sends a `server-side-fallback` beta to keep it. Last, a final `text` block loses its trailing whitespace. No explanation text needs removing: when the token can continue the response, the explanation sits in `stop_details.explanation`, and only model output is in `content`.